**Does `auto` count as human-in-the-loop? It asks for approval sometimes.**

It doesn't. The `auto` permission policy in Claude Managed Agents (beta) leaves the decision on each tool call to the server, which pauses for your approval when it reaches no determination. When the server allows a call, nobody reviews it first, and what the call does might not be reversible.

For any tool whose calls a person has to see before they run, configure `always_ask`, the policy that holds every call for approval. You can apply it to one tool with an entry in the toolset's `configs` array, using `"permission_policy": {"type": "always_ask"}`, and leave the remaining tools on `auto`.